A genealogy site turns transcribed family letters into summaries with Claude. Its C# importer runs unattended, and the developer would accept one more automatic attempt on a temporary failure if it means fewer letters end up in the manual redo pile.

In the Anthropic C# SDK, the `MaxRetries` property sets the number of retries, and the default is two. To raise it for everything that the importer's client sends, set it at construction:

```csharp
using Anthropic;

AnthropicClient client = new() { MaxRetries = 3 };
```

If only the summary call should get the higher count, apply it to that single method call with `WithOptions`, which does not affect the original client:

```csharp
var message = await client
    .WithOptions(options =>
        options with { MaxRetries = 3 }
    )
    .Messages.Create(parameters);
```

The property controls how many retries happen. They still apply to certain errors only, such as connection errors, timeouts, 429 and 5xx.